A genealogy service has two Claude products. Its chat feature calls the Messages API directly, and its family-tree builder runs on Claude Managed Agents. Both go quiet whenever an archive lookup takes a long time, and the team wants to know whether one feature helps both.

Async tools, which let Claude keep working while a tool call runs, launched in both places on December 9, 2026: on the Messages API, and in beta for Claude Managed Agents. Each product has its own mechanism. On the Messages API, where support depended on the platform and model, the application could answer a slow call immediately with a `tool_result` block whose `status` is `"running"`. In Managed Agents, the team turns the feature on when creating a session, by setting `async_tools` to:

```json
{"type": "enabled"}
```

Async tools change how a Managed Agents client answers tool calls, so the tree builder's tool-handling code needs review first.